**Keeping an install script and a cleanup script apart**

A game studio's build engineer, Yuki, has one script that installs tools on a fresh machine and another that deletes stale build artifacts weekly. Both are Claude Code `Setup` hooks, which are handlers that run when Claude Code is launched with certain flags. She doesn't want the cleanup to run during installation.

The matcher solves this. A matcher is the value that decides whether a hook runs for a given event, and on `Setup` it corresponds to the CLI flag that triggered the event:

| Matcher | Launch command |
| :- | :- |
| `init` | `claude --init-only` or `claude -p --init` |
| `maintenance` | `claude -p --maintenance` |

Yuki gave the installer `"matcher": "init"` and the cleanup script `"matcher": "maintenance"`. Her weekly job launches `claude -p --maintenance` with a prompt, which runs the cleanup hook and not the installer.